At a ski-rental chain, the web team and the kiosk team each assemble their own instructions, tool list and model choice for the same gear-advice helper, and the two copies have drifted apart. They want a single stored definition that both can point to.

In Claude Managed Agents, that definition is the Agent object. It is persisted and versioned, and it holds the agent's capabilities and persona: model, system prompt, tools, MCP servers and skills. The teams create it with:

```
POST /v1/agents
```

Both teams then start sessions, the stateful interactions created at `/v1/sessions`, and each session refers to the agent by its ID. The order is fixed: the agent has to exist before any session can start, so every flow begins with that call. A session can still override `model`, `system` or `tools`, but only for that one session.